A controller who must sign off on differences between the general ledger and a subledger needs those breaks found, traced to their root cause, and gathered into an exception report. Anthropic's anthropics/financial-services repository on GitHub contains an agent template that does this work for one trade date and a chosen set of asset classes. It is called GL Reconciler, and its managed-agent version sits under `managed-agent-cookbooks/gl-reconciler`.